The computed-figures rule of Anthropic's Claude for Manufacturing plugin, found in `computed-figures.md`, says that "A ratio comes from the same computation as its parts." Its example instruction to skills is: "Do not compute a control limit in code and then divide by it in your head." The file's sample figures block, the table of code-produced numbers, shows the compliant form, with a measured value divided by an upper control limit reported as 1.87 and both parts noted as coming from the same computation.